**Comparison: daily-outreach-todo and draft-in-my-voice in the XO Medtech plugin**

Two skills in the XO Medtech plugin for Claude deal with individual contacts, and they do different jobs. A skill is one of the plugin's named tasks. Both ship in the same plugin as Xo, the connector that connects to mcp.xomedtech.com.

| | daily-outreach-todo | draft-in-my-voice |
|---|---|---|
| Subject | Today's outreach to-do list for an XO Medtech campaign | A message for an XO Medtech contact |
| Action | Works through the list one contact at a time | Drafts or redrafts the message |
| Draws on | The campaign's to-do list for the day | One of the user's saved voice prompts |

The daily-outreach-todo skill starts from a campaign and a day. It is intended for a user who asks what outreach is due, or who wants to work their sequence or follow-ups. Its pace is a single contact at a time.

The draft-in-my-voice skill starts from a contact and a piece of writing. It covers two message types, the outreach email and the LinkedIn message, and it can produce a new draft or rework an existing one. The voice comes from a voice prompt that the user has saved. Saving a new voice prompt is a second function of the same skill.

A user asking which follow-ups to handle today is describing the job of daily-outreach-todo. Someone who already has a contact in mind and wants a LinkedIn message rewritten with a saved voice prompt is describing the job of draft-in-my-voice.